When it is unclear whether an element of a claim is met, the instruction to Claude is to flag the question and leave the decision alone, using the `partial` state to show the attorney which part is missing. Thin evidence is handled similarly: the cell becomes `needs-evidence` or `gap`, and web search, training data and "how these cases usually go" are all ruled out as filler. Anthropic's `/claim-chart` skill, in the litigation-legal plugin of the claude-for-legal repository, calls that second rule "no silent supplement."